Claude Sonnet 5, working alone at its default effort, scored 77.4% over two runs on Anthropic's SWE-bench Pro coding subset. That score is the baseline for two pairings in which Sonnet 5 was the executor, the model doing the task, with Claude Opus 5 as its advisor. The default-effort pairing ran on August 7, 2026, and was replicated exactly on August 8. The low-effort pairing ran once, on August 8, 2026. The solo runs came ten days later, and the single baseline serves both pairings.